Players of a live trivia game keep chatting with Claude while the server has an older stretch of conversation summarized. By the time the summary returns, Claude has answered another question, and the developer wonders where that answer goes.

On-demand compaction (Claude API beta, header `compact-2026-09-04`) summarizes only the messages in the compaction request. Later turns aren't covered, so they go after the `compaction` block, unchanged. Compaction in the background is built on this behavior.

If the request ended on a `user` turn, the reply that arrived during summarization directly follows the block. Two consecutive `assistant` messages result, which is acceptable because the block remains first. With block values shortened:

```json
[
  {"role": "assistant", "content": [
    {"type": "compaction", "content": "Summary of the conversation: ...", "signature": "EuYBCkQY..."}
  ]},
  {"role": "assistant", "content": "Correct, the answer is Saturn."},
  {"role": "user", "content": "Next question, please."}
]
```